**Questions and Answers: Finding Hidden Bottlenecks in Code**

**Which document do these answers draw on?**
They come from "Optimize code performance quickly," a claude.com article by Anthropic, dated October 6, 2025 and filed under Claude Code. It explains how to use Claude.ai (a web interface) and Claude Code (an agentic terminal coding tool) to catch bottlenecks before they slow production, replacing reactive profiling with proactive optimization.

**What does a manual algorithm review look for?**
Reviewers check for nested loops, inefficient data structures and redundant operations. The job includes calculating time complexity and replacing brute-force solutions with optimized implementations.

**Why can manual review miss things?**
The article gives two reasons. The work requires deep codebase knowledge, and modern codebases can hold hundreds of thousands of lines, where critical bottlenecks hide in unexpected places and escape the initial review.

**What does a Claude.ai diagnosis look like?**
The article's illustration involves a function that slows a user dashboard. Claude reports a nested loop with O(n²) complexity and a database call in the inner loop. It then offers a version built on a single query and a hash map lookup.

**How should Claude Code be pointed at a very large codebase?**
The advice is to run it inside performance-critical directories, with `api/` and `core/` as the examples. Static assets and configuration files that don't affect performance are then left out of the analysis.

**What if the same inefficiency appears in many places?**
Claude Code is described as identifying recurring inefficiencies and suggesting architectural fixes for several bottlenecks simultaneously. The article lists connection pooling, strategic caching and optimized database query patterns.